**Who can change the charter of an MCP group**

Approval from Core Maintainers is needed before the charter of any Model Context Protocol (MCP) Working Group or Interest Group can be altered. The change must first be proposed by someone in one of the named roles: a Lead or Facilitator, who provides the group's operational leadership, or a Core Maintainer. This pairing of proposal and approval is the charter amendment rule in SEP-2149 (MCP Group Governance and Charter Template), a process Specification Enhancement Proposal created 2025-01-15 that has reached Final status.